**Picking the text block from `response.content` in Python**

*I was going to grab whichever item comes first in `response.content` as my legal summary. Is there a more explicit way with the Python SDK?*

Select by type instead of by position. Claude's response holds content blocks, each with a `type`, and the summary is the `text` of the first block whose type is `"text"`:

```python
import anthropic

client = anthropic.Anthropic()

notes = "Sublessor: Example Corp."

response = client.messages.create(
    model="claude-opus-5-6",
    max_tokens=16000,
    system="You are a legal expert that summarizes notes on one document.",
    messages=[{"role": "user", "content": f"Summarize these notes:\n{notes}"}],
)

summary = next(block.text for block in response.content if block.type == "text")
print(summary)
```

The generator expression skips blocks of any other type, and `next()` returns the first match. The same line works at the end of meta-summarization, where a final call to Claude Opus 5.6 combines separately generated chunk summaries into one.